The owner of a small heating and cooling company checks her ads on a Monday and sees that each new lead cost far more last week than usual. Her first instinct is to switch the campaign off.

The ad-manager skill in Anthropic's Small Business plugin, published in the GitHub repository anthropics/knowledge-work-plugins, counts that move as a mistake. Its gotchas file shows the response Claude should avoid, with illustrative figures:

```
Cost per lead jumped from USD 54 to USD 89 this week. Pause the campaign.
```

Cost per lead is the ad spend divided by the leads it brought in. The skill's reasoning is that small accounts swing hard from week to week, and that reacting to ordinary swings destroys the ad platform's learning and makes results worse. A single expensive week is not enough evidence to pause a campaign.